**Does the ticket-triage skill give me canned wording for billing complaints?**

Yes. The ticket-triage skill (`/ticket-triage`) in Anthropic's customer-support plugin, in the GitHub repository anthropics/knowledge-work-plugins, includes this initial-response template for billing tickets:

```
I understand billing issues need prompt attention. Let me
look into this for you.

[If straightforward: resolution details]
[If complex: "I'm reviewing your account now and will have
an answer for you within [timeframe]."]
```

The opening acknowledges that billing issues need prompt attention, and the reply then branches. When the issue is straightforward, the response gives the resolution details. When it is complex, the response tells the customer that the account is being reviewed and promises an answer within a stated timeframe, which replaces the `[timeframe]` placeholder.